A catering app has Claude Opus 5.5 reason through a 200-guest menu, then passes the chat to another model for small edits. Its developer needs to know which handoffs let the second model use that reasoning, held in thinking blocks that the app resends to the Claude API.

From Opus 5.5 or Claude Opus 5, a switch to Claude Sonnet 5.6, Claude Opus 5.6, Claude Fable 5.2, Claude Mythos 5.2, Claude Fable 5.1, or Claude Mythos 5.1 keeps the blocks. A switch to Claude Sonnet 5.5 or Claude Haiku 5.5 doesn't: the API drops them, unbilled and without an error.

Sonnet 5.6 therefore suits the editing step, with one limit on the next hop. Its own blocks are read by just one other model, Opus 5.6. Returning the chat to Opus 5.5 leaves out whatever Sonnet 5.6 reasoned during the edits.